`OrganizationUser` is the object returned by the Claude API's Update User endpoint, `POST /v1/organizations/users/{user_id}`, which updates a member's organization role. The example 200 response shows six fields: `id`, `added_at` (a timestamp), `email`, `name`, `role`, and `type`, whose value is `"user"`. The sample's `role` reads `admin`, although `admin` cannot be assigned through the API.

```json
{
  "id": "user_01WxYzAbCdEfGhJkMnPqRsTu",
  "added_at": "2024-10-30T23:58:27.427722Z",
  "email": "user@example.com",
  "name": "Jane Doe",
  "role": "admin",
  "type": "user"
}
```